A property manager keeps dozens of inspection reports on her computer. Getting AI help has so far meant attaching each one to a conversation, pasting in text, and saving the output back to a folder by hand. She would like to drop those steps.

Claude Cowork, which runs in the Claude desktop app, has a capability that Anthropic's product guide calls local file access. It reads from and writes to files on the user's machine directly. The guide spells out what this removes: "No uploading, no downloading, no copying things into a chat window." Because the access goes in both directions, Claude Cowork can read the inspection reports where they are stored and write its result to a file on the same machine.